Yuki runs Claude Code on the workstation of a university robotics lab. She wants its sessions handled only by whoever is sitting at the bench, and so far she has relied on a sticky note asking students not to operate them from elsewhere. A setting does this job better than the note: `disableRemoteControl` turns off Claude Code's Remote Control feature.

The key's scope is `Any file`, so she doesn't need an administrator to deploy it. She can add it to the user file `~/.claude/settings.json`, to the project file `.claude/settings.json` in the lab's repository, or to the local file `.claude/settings.local.json`. If the university's IT group manages Claude Code centrally, `disableRemoteControl` can also go in the managed settings that the organization deploys.